Writing the runbook for a subtitle-translation service, a developer reaches the step where a Google Cloud rule blocks permissions for anyone outside approved organizations. The team would rather not enforce a second policy on the project. The bucket is for customer-owned storage in Enterprise Frontier Safeguards (EFS, in beta), where a Claude workspace's Sealed Safety Data sits in your own cloud account.

The blocking rule is `constraints/iam.allowedPolicyMemberDomains`, and the option that fits is called forcing account access. It has three moves:

1. Take the constraint off the bucket's project.
2. Apply the Terraform setup file from the Claude Console.
3. Put the constraint back.

The runbook needs one more line, because this is a recurring chore. Whenever a later apply adds a grant or replaces one, the constraint has to come off and go back on again. Allow up to 15 minutes for each policy change.